The branches in `git.allowed_push_refs` are disclosed to an agent by a self-hosted Claude Managed Agents server only after the server has refused one of its pushes. Your prompt should fill that gap by stating the target branch. With `refs/heads/agent/` allowed, for example, the prompt can say "Push your changes to `agent/fix-tests`," so the agent knows a permitted branch from the start.